A filled variant takes priority over attached raw JSON when the Anthropic Go SDK serializes a union value. That matters if you restore one tool definition or one message from storage, because `UnmarshalJSON` can fill a variant, and the Claude API would then receive that variant in place of the stored JSON. Leave the parsing step out for such values:

```go
var tool anthropic.ToolUnionParam
param.SetJSON(storedTool, &tool)
```

For a value that is a union in its own right, like `ToolUnionParam` or `MessageParam`, the only call to make is `param.SetJSON`, which requires SDK v1.20.0 or later.